**Judging a new model in minutes**

When a model is released, its published scores reveal little about how it will handle a particular scientist's tasks. A personal benchmark, made of tasks that matter to that scientist and run the same way each time, answers the question within minutes. It is paired with a decision, taken beforehand, about how to act once a model improves. Claude Academy's AI Fluency for Scientists (beta) teaches this under "Set benchmarks for the progress that matters to you."